**Question: What shape does the payload take for a Claude batch in Node with TypeScript? Do I just pass an array of prompt strings?**

Plain strings aren't the format. With `@anthropic-ai/sdk`, call `client.messages.batches.create` with a `requests` array. Each entry has a `custom_id`, which is your own label, and `params`, which holds the Messages API request:

```typescript
import Anthropic from "@anthropic-ai/sdk";

const client = new Anthropic();

const messageBatch = await client.messages.batches.create({
  requests: [
    {
      custom_id: "request-1",
      params: {
        model: "claude-opus-5-6",
        max_tokens: 16000,
        messages: [{ role: "user", content: "Describe how tides work" }],
      },
    },
  ],
});

console.log(messageBatch.id, messageBatch.processing_status);
```

The Message Batches API returns a batch object with an `id` and a `processing_status`. Keep the `id`, because polling, reading results and cancelling all take it as their argument.